`anthropic-workspace-id` is the Claude API response header to compare against a workspace's ID when testing separated traffic. Once you have a workspace for customers eligible for zero data retention (ZDR) and another with 30-day retention for ineligible customers, send a single request through each and confirm that the header value matches the intended workspace. While ZDR access is still off, run the test with a model that doesn't require data retention.